**Three ways a compiled rule can be broken**

A rule might test `creative_has_disclamer`, a field the schema doesn't have. It might compare `ad_category` with `"liquor"`, which is not in that field's enum. Or it might place the context key `state` inside `when`, the violation condition, where only extracted fields belong:

```python
"when": {"field": "state", "op": "eq", "value": "NJ"}
```

The Claude Cookbook content moderation guide (Python) detects all three mistakes with its static checker, `validate_document`. During a real compile, the checker's messages are passed to Claude word for word so it can correct the rules.